**Annotated request: the setup half of an async tools call on the Claude Messages API**

Async tools let an application acknowledge a slow custom tool call immediately and deliver the outcome later. This is the top of a request body that uses them:

```json
{
  "model": "claude-opus-5-6",
  "max_tokens": 16000,
  "tools": [
    {
      "name": "run_tests",
      "description": "Run the test suite of one package. A run takes minutes.",
      "input_schema": { "type": "object", "properties": { "package": { "type": "string" } }, "required": ["package"] }
    },
    { "type": "wait_20261101", "name": "wait" }
  ],
  "messages": [
    { "role": "user", "content": "Run the tests of the api package and tell me what failed." }
  ]
}
```

**`model`.** The example uses `claude-opus-5-6` with `max_tokens` of 16000. Claude Opus 4.8 and newer models support async tools. An older model returns a 400 error for a request that includes the wait tool. The feature needs no beta header of its own.

**First entry in `tools`.** `run_tests` is an ordinary custom tool with a name, a description and a schema. No field marks it as async. A call to it turns async when the application answers it with a `tool_result` whose `status` is `"running"`. Only custom tools that the request defines qualify.

**Second entry in `tools`.** The wait tool has two fields: the type `wait_20261101` and the name `wait`. It carries neither `description` nor `input_schema`. Claude calls it when it has nothing else to do or say until a result arrives, and the application answers it.

**`messages`.** The array starts with the task. In the example where `claude-opus-5-6` calls `wait`, four messages follow:

1. `assistant`: a `tool_use` of `run_tests`.
2. `user`: a `tool_result` with `status: "running"`.
3. `assistant`: text plus a `tool_use` of `wait`.
4. `user`: one `tool_result` for `wait` and one for `run_tests`.